**What condition should decide whether my client shows an approval prompt for a Managed Agents tool call?**

Use the event's own verdict, `evaluated_permission === 'ask'`, and ignore which policy you configured for the tool. In Claude Managed Agents, a call needs confirmation in two situations: the tool has `permission_policy: { type: 'always_ask' }`, or it has `{ type: 'auto' }` and the server couldn't reach a determination. The field covers both, while a check against your `always_ask` configuration misses the second. A TypeScript test for it:

```ts
const needsConfirmation =
  (event.type === 'agent.tool_use' ||
    event.type === 'agent.mcp_tool_use' ||
    event.type === 'agent.custom_tool_use') &&
  event.evaluated_permission === 'ask'
```

When it's true, send a `user.tool_confirmation` for that event.